**`feedbackDrafts` (removed)**

`feedbackDrafts` was a Claude Code setting in the privacy and telemetry group. It was removed on December 7, 2026, together with Claude-drafted feedback. The key's scope was `User or managed`, meaning the user file `~/.claude/settings.json` or the managed settings that an organization deploys, and not the project or local settings files.